"How to control costs and show ROI for Claude Code on Google Cloud" is an on-demand webinar on claude.com, and one of its topics is showing the return on an investment in Claude Code on Google Cloud. The method it teaches is to connect usage data to productivity signals. It names three examples of such signals: commits, pull requests and cost per commit.